A freelance web developer named Tomás keeps a personal command that tidies a client site before handoff. One morning Claude Code prints `to use your /ship, turn ship-local off in skillOverrides`, and he isn't sure whether his command is broken.

That line means his custom command didn't load, because its name matches Claude Code's built-in `/ship`, which opens pull requests. Any other line starting with `to use your /ship` or `to use your /steward` means the same thing for a custom skill or command with either name.

Tomás has two ways out. He can rename his command and restart Claude Code. Or he can keep the name and turn off the built-in one: for `/ship` alone, he sets `"ship-local": "off"` under `skillOverrides` in a settings file, which needs Claude Code v2.1.333 or later, and then restarts.